**Comparison: two invoice skills in the retiring Intuit QuickBooks plugin**

Two skills in the Claude marketplace plugin "[Retiring] Intuit QuickBooks" deal with invoices. A skill is a named capability whose description tells Claude what it does and when to use it. One of these two produces billing documents and the other follows up on payment.

| | `email-to-estimate-invoice` | `chase-overdue-invoices` |
|---|---|---|
| Job | Turns a customer email thread into a ready-to-send QuickBooks estimate or invoice | Sends payment reminders for invoices |
| Works from | A customer email thread | Invoices and their aging |
| Distinctive trait | Output can be either an estimate or an invoice | Tone is matched to the invoice's aging |
| Example request | "create an invoice from my email thread" | "send a reminder", "remind about invoice" |
| Wording of the trigger | "Use when the user asks to" | "ALWAYS use this skill when the user asks to" |

The trigger wording differs in strength. The reminder skill's description capitalizes ALWAYS, so it instructs Claude to use that skill every time a user asks to "send a reminder" or "send reminder to invoice". The email skill's description uses the plainer "Use when".

Both skills belong to a connector with an end date. Until it retires, the connector can still send invoices, estimates and payment links, and can fetch reports, bills, customers, payroll and loan details. It leaves the directory on Dec 22, 2026 and stops working in January 2027.